# Display versus storage: rules for a Claude Sonnet 5.6 tool-use loop

An agent loop on the Messages API does two separate things with each response: it shows content to the user, and it stores content to send back. Claude Sonnet 5.6 calls for a different rule for each job.

| Block | Show it? | Send it back? |
| --- | --- | --- |
| `text` | Yes | Part of the history |
| `thinking` with text | Yes | Yes, unchanged |
| `thinking` with no text | No | Yes, unchanged |

**Do** branch on each block's `type`. A Claude Sonnet 5.6 response can begin with `thinking` blocks at any time.

**Don't** index into the first block. `content[0].text` breaks as soon as a `thinking` block leads the list.

**Do** request thinking text when users watch the agent work. Set `display` in the thinking configuration to `"updates"` (beta header `thinking-display-updates-2026-08-18` required) or `"summarized"`. Ruby spells the field `display_`; C# and Go spell it `Display`.

```json
"thinking": { "type": "adaptive", "display": "summarized" }
```

**Don't** expect progress updates, the notes the model writes between tool calls, to stay where they were. Claude Sonnet 5, Sonnet 4.6, Sonnet 4.5, Sonnet 4, Haiku 5.5 and Haiku 4.5 deliver them as `text` blocks. Claude Sonnet 5.6 places any update longer than a sentence or two in a `thinking` block, and an interface that renders only text goes quiet. An interface that relied on `between_tools` with Claude Sonnet 5.5 loses the updates as well.

**Do** preserve arrival order when rendering `text` and non-empty `thinking` blocks. Asking for progress updates in the prompt is a further option.

**Don't** reuse the display filter for storage. Skipping empty `thinking` blocks is correct on screen, but the loop must return every one of them to the API unmodified.